Channel lists in the Claude Tag API (beta, Claude Enterprise organizations only) contain a Slack channel only when that channel is set up. They are not a directory of every channel in a workspace. A channel outside the lists stores no settings, so it follows its workspace. To learn what applies in such a channel, read the workspace with inherited values, since no channel-level value exists to change the result.